**Quiz: predict what this Claude SDK code does on API version `2026-10-21`**

In the PHP SDK for this API version and in Ruby SDK v2, every message object belongs to a class for its role (user, assistant, or system). Predict each result before reading the answer.

**1. PHP:** `MessageParam::with('Hello, Claude', 'user');`
It throws `UnhandledMatchError`, because the first parameter is now `role`. PHPStan stays silent about it. Swap the arguments, or write `UserMessageParam::with('Hello, Claude')`, which needs no role.

**2. PHP:** the same old order, with a list as `content` or an enum case as `role`.
This time the error is a `TypeError`.

**3. PHP:** `$message instanceof MessageParam`
The result is false for every object.

**4. PHP:** passing a message to `function send(MessageParam $message): void {}`
PHP throws a `TypeError`, as it does for a return type with that name. Declare `UserMessageParam|AssistantMessageParam|SystemMessageParam` instead.

**5. Ruby:** `message = Anthropic::MessageParam.new(role: :user, content: "Hello, Claude")`
The call works and yields an `Anthropic::UserMessageParam`, the class you can also build with `Anthropic::UserMessageParam.new(content: "Hello, Claude")`.

**6. Ruby:** `Anthropic::MessageParam.new(content: "Hello, Claude")`
It raises `ArgumentError`, since `role:` is missing. A role outside the three does the same. The method is keyword-only, so a hash goes in as `MessageParam.new(**hash)`.

**7. Ruby:** `message.is_a?(Anthropic::MessageParam)` for the message from question 5.
The answer is `false`, yet `grep(Anthropic::MessageParam)` and `when Anthropic::MessageParam` both match it.

**8. Ruby:** `message[:role]` for that same message.
It is `nil`, and `to_h` lacks `:role` too. Read `message.role`.